**Linking raw HTTP Claude API requests to C# traces**

If a C# application reaches the Claude API without the Anthropic SDK, whether through raw HTTP or some other client, it can still tie API spans to its own OpenTelemetry traces. The request headers must carry the trace context of the active span. Build a `PropagationContext` from `Activity.Current` and `Baggage.Current`, then supply a callback that adds each key and value to the headers of `request`.

```csharp
new TraceContextPropagator().Inject(new PropagationContext(Activity.Current?.Context ?? default, Baggage.Current), request, (carrier, key, value) => carrier.Headers.Add(key, value));
```

The class doing the injection is `TraceContextPropagator`.